Amara maintains an open-source charting library and is travelling with a borrowed laptop and her phone. She has three chores queued, one of them slow, and none of the repositories are cloned on the machine in front of her. Installing a toolchain for a two-day trip makes little sense.

Claude Code on the web fits her situation. It runs in the browser at claude.ai/code and needs no local setup. She can work on repos that she doesn't have locally, run multiple tasks in parallel, and kick off the long-running job and check back when it is done. It is available on desktop browsers and in the Claude app for iOS and Android, so both the laptop and the phone give her access. It works with a Claude subscription.